**Q: Twenty years in coding here. Say the A1c is elevated but the assessment only names type 2 diabetes. Does Anthropic's ICD-10-CM skill pick up hyperglycemia from the lab?**

No. The icd10-cm-skill in the Claude for Healthcare plugin requires a complication or subtype to be linked by the clinician, not assembled from data. Lab values, vitals and imaging findings don't make a complication codable by themselves.

Your case is one of its examples: an elevated A1c does not establish "T2DM with hyperglycemia" unless the clinician's own assessment states it. Likewise, an echo finding does not establish the heart-failure subtype without that statement. Codes come from the assessment wording, and when the assessment names the condition without the complication, the condition is coded unspecified.